One agent maintains the backend of a bike-share app. Its single long prompt covers writing the change, hunting race conditions and adding tests, and it carries every tool. The developer wants each job handled separately.

Claude Managed Agents (beta) supports this with a multiagent session, in which a lead agent delegates to other agents. When sub-tasks need different skills, each specialist is created as its own agent with its own model, a narrow `system` prompt and only the tools it needs. The lead then lists the specialists by ID in its `multiagent` config. In the Python SDK, which sets the `managed-agents-2026-04-01` beta header automatically:

```python
reviewer = client.beta.agents.create(
    name="Concurrency reviewer",
    description="Read-only reviewer for race conditions. Give it changed file paths and invariants; it reports file:line findings.",
    model="claude-sonnet-5-6",
    system="Review only the files you are pointed at. Report each finding as file:line.",
    tools=[{"type": "agent_toolset_20260401",
            "default_config": {"enabled": False, "permission_policy": {"type": "auto"}},
            "configs": [{"name": n, "enabled": True} for n in ("read", "glob", "grep")]}],
)
```

Each further specialist is created the same way. The returned `reviewer.id` goes into the lead's `subagents.predefined_agents` list under `"type": "multiagent_20261001"`. Names must be unique across that list.